**The `owner` field of a Plugin**

`owner` states who owns a Plugin returned by the Plugins API. It has `type: "organization"` when the Plugin lives in a plugin marketplace that the organization owns. It has `type: "user"`, together with a `user_id`, when the Plugin lives in one member's personal plugin marketplace. The Plugins API is open to Claude Enterprise organizations only, leaving out Claude Console organizations and those with HIPAA readiness enabled.

```json
"owner": {
  "type": "organization"
}
```